**Why stack health doesn't prove a certificate is good**

Deploying a certificate and then watching the tunnel stack won't tell you whether a Claude Enterprise MCP tunnel trusts it. A stack serving an untrusted certificate looks fine while every request fails, as the proxy has no way to notice the problem. The safeguard comes earlier: run the server certificate check on each certificate you issue, ahead of deployment.